Ingesting transcript outputs is the last of five steps in an asynchronous Zoom Scribe job. Just before it comes an inspection of `/jobs/{jobId}/files`. Before that inspection, the caller has two options for following the job: polling `/jobs` or waiting for a webhook. Both options come after the first two steps, which are submitting the batch job and getting back its `job_id`. This sequence is the batch pipeline set out in the Zoom plugin's scribe skill, part of Anthropic's anthropics/knowledge-work-plugins repository.